**My older MCP server never sent `resultType` and clients were fine. Can I keep skipping it after moving to protocol version 2026-07-28?**

No. Servers implementing Model Context Protocol (MCP) version 2026-07-28 MUST include `resultType`. The field is a string that indicates the type of the result, so the client can determine how to parse the result object. It is inherited from `Result` and appears, for example, in `CompleteResult`, the answer to a `completion/complete` request.

The allowance for a missing field covers older servers only. For backward compatibility, a client that receives a result without `resultType` from a server implementing an earlier protocol version MUST treat the absent field as `"complete"`. Once your server implements 2026-07-28, it has to send the field itself, as in `"resultType": "complete"`.